**Why Claude suggested changes and did not make them**

A request like "Can you suggest some changes to improve this function?" can come back from Claude 4.6 and later models or Claude Haiku 4.5 as advice with no edits, even when edits were the intent. The cause is precise instruction following: the prompt asked for suggestions. Rewording it as "Change this function to improve its performance." leads Claude to implement the work, and so does "Make these edits to the authentication flow." Anthropic's prompting guidance calls these explicit instructions.